**Code for the server relay pattern**

In the server relay pattern from the Zoom plugin's Collaborative Apps guide (Anthropic's knowledge-work-plugins repository), the Zoom App client opens a Socket.io connection to its backend and reads `meetingUUID` from `zoomSdk.getMeetingUUID()`. It joins a room named by that value with a `join` event. After that, user actions go to the server as `action` events, and the app re-renders whenever a `state-update` event arrives.

```javascript
const socket = io('https://your-server.com');
const { meetingUUID } = await zoomSdk.getMeetingUUID();
socket.emit('join', { room: meetingUUID });

socket.on('state-update', (state) => renderApp(state));
socket.emit('action', { type: 'vote', option: 'A' });
```